Scrolling through a session log, a statistician sees an error line right after the judge planned a round and fears that one of the planner's tries has been used up.

In the check step, `/math-proof:siege` (math-proof plugin for Claude Code) runs its `ledger.py` script, written SCRIPT:

```
SCRIPT check DIR {r} {CAP} {MIN_ROUNDS} {attempt}
```

The arguments are the run directory, the round number, the round's cap on queries, the MIN_ROUNDS setting and the attempt number. The script numbers and appends the round's ledger lines to `DIR/ledger.md` and prints exactly one verdict line, beginning `WAVE`, `CONCLUDE`, `RETRY` or `TAIL`. A line beginning `ERROR:` is no verdict: the command was malformed. DIR must come first, as an absolute path, then the four numbers. Running the corrected command again does not count as a plan attempt.